Teams whose code is on GitHub, GitLab, Bitbucket, Azure DevOps, or Gerrit are on a platform where Qodo's AI-generated pull request review comments can be brought into Claude Code and fixed. Those five are the platforms named as supported by `qodo-pr-resolver`, the skill in the Qodo plugin that retrieves review comments for the current branch's pull request.